A mobile developer wants @Claude to read the shared design-system code and to push changes to his app's code. The company-wide settings cover the first repository, and his Slack channel's settings cover the second. He asks whether one session gets both.

It does, provided that both sets of settings apply to the session. Each set is an identity profile, a named, reusable bundle of policy for @Claude. According to the `config-guide` skill of the claude-tag-troubleshoot plugin, a profile can grant the session read access, and optionally write access, to specific GitHub repositories. The effective set of permissions is the union across every profile that applies to the session. An org-level profile with read access to the design-system repository and a channel profile with write access to the app repository combine, so the session holds both grants.